A warehouse-labeling vendor runs a long export of its instruction-folder history and saves its place between batches. Halfway through, a deploy removed the `skills-2025-10-02` beta header, and the job tried to resume from the saved cursor.

That cannot work on the Skills API, since page cursors issued under one response shape are invalid on the other. The export must restart from the first page, and its logic needs two more updates. Without the header, list responses are `{ data, next_page }`; the `has_more` field belongs to the beta shape `{ data, has_more, next_page }`. Versions of an Agent Skill now arrive newest first, whereas the beta listed them oldest first.

Page size is set with `limit`, which takes values from 1 to 1,000 and defaults to 20.